For availability, an operator of MCP tunnels on Claude Platform, which are in research preview, can run copies of the same deployment on more than one host. Each copy contains the cloudflared connector and Anthropic's proxy, and all of them attach to the same single tunnel. The unit being replicated is the tunnel stack, which serves exactly one tunnel however many hosts it runs on.